Parallel Search, a plugin in the Claude marketplace, has four web monitoring tools: `web_monitor_create`, `web_monitor_list`, `web_monitor_events` and `web_monitor_cancel`. The listing presents web monitoring as a way to track changes over time. Unlike the plugin's features that work without an account, monitoring requires the user to sign in to Parallel.